A session on a self-hosted Claude Managed Agents server can run with its repository missing while the client sees no error at all. This silent outcome happens when the worker was launched without the step that clones the session's repositories. If an agent in a custom sandbox image finds no repository, check whether the worker's command is preceded by `cma-with-repositories`, the script copied from `image-build/with-repositories.sh` in the release archive.